Roughly 60%, 30% and 10%: these are the shares of study time given, in order, to learning, drilling and review when a law student has at least four weeks before an exam. The percentages are approximate. This three-phase split is the normal mode of `/law-student:study-plan`, a skill in the Law Student plugin of Anthropic's claude-for-legal GitHub repository.